A vendor runs a security analysis workbench built on Claude. One client, a penetration-testing firm, has been approved for Anthropic's Cyber Verification Program, and the vendor's sales lead proposes advertising the workbench itself as approved for all clients.

That claim would be wrong. An end customer's approval for an Anthropic program, such as the Cyber Verification Program, belongs to that end customer. It doesn't belong to the platform through which the customer uses Claude, so the firm holds the approval and the vendor does not.

On Claude Platform, the vendor's part involves user profiles, which let Anthropic tell one end customer's requests apart from the vendor's and other customers'. A profile is required for an end customer who uses an Anthropic program through a platform. The vendor creates one for the firm with `POST /v1/user_profiles` and sends its `uprof_` ID on every request made for the firm.